**We gave our design team's RBAC Group its own installation setting for a plugin, and now we want to drop it. What happens to the people in that group afterward?**

They fall back to other settings. When you remove an RBAC Group's setting with the Remove Plugin Installation Setting endpoint of the Claude Plugins API, the group's members are covered by the Plugin's organization-wide setting or by the settings of the other groups they belong to. You make the call with the group's ID, prefixed `rbac_group_`, as the `target`:

```
DELETE /v1/organizations/plugins/{plugin_id}/installation_settings/{target}
```

The Plugin must be organization-owned, and the group must hold a setting of its own, or the response is 404. The Plugins API is limited to Claude Enterprise organizations without HIPAA readiness enabled.